Leaving the system prompt out does not give a Claude Code harness on Claude Opus 5 any built-in guidance about subagents, and supplying a custom system prompt does not either. In both cases the developer is responsible for adding a delegation instruction, meaning text that says which tasks justify launching a helper agent. This matters because Claude Opus 5 delegates more readily than earlier models. The one configuration in which Claude Code contributes such an instruction itself is the `claude_code` system prompt preset.